**Do file uploads to Claude show up in audit logs?**

They do for Enterprise organizations, the only ones that have audit logs. The `file_uploaded` event records that a file was uploaded, and it was added on 2024-09-04. Its entity type is `file`, meaning a file uploaded to Claude, so the `entity_info` column identifies the file with its `uuid` and, when available, its `name`. The `file` entity type has no metadata fields. Adding a document to a project's knowledge base has its own event, `project_document_created`, with the entity type `chat_project_document`.